A board-game publisher meant to let Claude read only its public rulebook folder, so a developer entered `/docs` as the path. Claude could then also load `/private/docs/plan` and `/docs-old`.

In a Claude Tag domain entry (Claude Tag API, beta, Claude Enterprise organizations only), each item in `path_patterns` is an RE2 regular expression, not a folder name. It is compared with the request's decoded path, minus the query string, and it can match anywhere in that path. Starting the pattern with `^` ties it to the beginning:

```json
{
  "match": {"hosts": ["example.com"], "path_patterns": ["^/docs/"]},
  "action": {"type": "allow"}
}
```

This version covers paths under `/docs/` but not `/docs` itself. Text after `?` can't be used to select requests, because the query string is dropped before the comparison.